To find out what is costing a BigCommerce store sales, a merchant can run an audit on the store's URL. The Claude marketplace carries a plugin built for this purpose: it takes a BigCommerce store URL as the thing to be audited and looks for the causes of lost sales. That plugin is named BigCommerce Sales & CRO - Automations.app, where CRO abbreviates conversion rate optimization.